**Did self-hosted Claude Managed Agents 0.20.0 change who we have to trust? I'm reviewing permissions before we upgrade.**

It did, in two places. A user with the `developer` role became able to set session metadata to pose as someone else. That matters if any of your services trusts session metadata in headers or agent tokens. In that case, keep the `developer` role only for people that you trust.

The second change concerns sessions with Git repositories. Release 0.20.0 told agents to follow the skills in a repository's `.claude/skills` directory, so commit access is a way to influence an agent. Check who can commit to each repository that your sessions use.